**Why a Slack conversation with Claude is missing from claude.ai/recents**

Someone who talked with Claude in Slack and then looks for the exchange at claude.ai/recents will not find it there. The reverse also holds: chats begun in the Claude web app cannot be opened from Slack. The two platforms hold separate conversation histories, which keeps work organized across them. This separation is part of how Claude Tag, the Slack integration in beta for Team and Enterprise plans, stores conversations.